The tax-season-organizer skill, from Anthropic's small-business plugin, instructs Claude never to give an estimated quarterly payment as a bare dollar figure. The amount is to come with its assumptions: the federal bracket used, the business structure (sole proprietor, for example), whether prior-year safe harbor data exists, the fact that state taxes are not included, and the fact that the QBI deduction is not applied. The skill also has Claude add a note to review the figure with an accountant.